A Zoom token request that comes back with a 404 or with HTML points to a check of which endpoint is being called. Zoom OAuth splits its work across two URLs: tokens are requested from `https://zoom.us/oauth/token`, and authorization goes through `https://zoom.us/oauth/authorize`. Confirming this split is step 2 of the OAuth 5-Minute Preflight Runbook in the partner-built Zoom plugin for Claude.